Two places can supply the proxy for a Java application that calls the Claude API through the Anthropic Java SDK. One is the JVM: settings such as `-Dhttps.proxyHost` are followed by default. The other is the code that builds the client, which suits an application that wants to name the host and port itself. There, the address is wrapped in a `java.net.Proxy` and handed to `AnthropicOkHttpClient.builder()` through `proxy()`.

```java
Proxy proxy = new Proxy(Proxy.Type.HTTP, new InetSocketAddress("proxy.example.com", 8080));

AnthropicClient client = AnthropicOkHttpClient.builder()
    .fromEnv()
    .proxy(proxy)
    .build();
```